**Q: Which events in the Compliance API cover webhooks for Claude Code Security?**

Four activity types in the Claude Compliance API feed, `GET /v1/compliance/activities`, track Claude Code Security outbound webhooks:

- `claude_code_security_webhook_created`: a webhook was created.
- `claude_code_security_webhook_updated`: a webhook was updated.
- `claude_code_security_webhook_deleted`: a webhook was deleted.
- `claude_code_security_webhook_secret_updated`: the webhook's HMAC signing secret was rotated.

All four have a required `actor` and a required `webhook_id`, so you can group a webhook's history by that ID. They also share `scan_project_id`, which is optional and nullable, so your code should handle it being missing or null. To fetch one type, use the `activity_types[]` query parameter, which can't be combined with `exclude_activity_types[]`:

```
GET /v1/compliance/activities?activity_types[]=claude_code_security_webhook_deleted
```